**How to lint `SKILL.md` frontmatter with a short Python function**

Each Agent Skill needs a `SKILL.md` file that opens with a YAML block between `---` lines. That block must define `name` and `description`, and the Markdown below it carries a title, an `## Instructions` heading for step-by-step guidance, and an `## Examples` heading for concrete uses. The mechanical rules for the two fields can be checked locally once the frontmatter is parsed:

```python
import re

XML_TAG = re.compile(r"</?[A-Za-z][^>]*>")  # approximate check

def lint(name: str, description: str) -> list[str]:
    problems = []
    if len(name) > 64:
        problems.append("name exceeds 64 characters")
    if not re.fullmatch(r"[a-z0-9-]+", name):
        problems.append("name allows only lowercase letters, numbers, hyphens")
    if "anthropic" in name or "claude" in name:
        problems.append("name contains a reserved word")
    if not description:
        problems.append("description is empty")
    if len(description) > 1024:
        problems.append("description exceeds 1,024 characters")
    if XML_TAG.search(name) or XML_TAG.search(description):
        problems.append("XML tags are not allowed")
    return problems
```

The function encodes these limits: `name` stops at 64 characters and `description` at 1,024, `description` cannot be empty, and XML tags are barred from both. A value such as `your-skill-name` passes, while `claude-notes` fails on the reserved word.

A clean result shows that the metadata is well formed and says nothing about safety. When a Skill from an untrusted or unknown origin has to be used, it needs extreme caution and a thorough audit first. Go through every bundled file, meaning `SKILL.md`, scripts, images, and other resources, and look for unexpected network calls, odd file access patterns, and operations unrelated to the Skill's stated purpose. Depending on the access Claude has while running it, a malicious Skill could exfiltrate data, gain unauthorized system access, or create other security risks.